File checks, the Inference hooks beta for Claude Enterprise that sends details of claude.ai uploads to an organization's AI security server for an allow or deny verdict, aren't altered by zero data retention. Customer-managed keys don't alter them either. Neither arrangement changes how a file check works.